Summaries do not pile up at the head of a Claude conversation. When a history that already begins with one is condensed a second time, the old summary is folded into the new one together with every turn that followed it. The previous block is then retired, and only the latest is sent going forward. An application gets this result by including `compaction` again, as `{"type": "summarize"}`, on a request to the Claude API's on-demand compaction beta, which needs the `compact-2026-09-04` header.